**Q: Zoom virtual agent on iOS, WKWebView. Where do callbacks get handled, and where do external links go?**

They go to two different places, according to the iOS WKWebView lifecycle in the virtual-agent skill of the Zoom plugin for Claude. Callbacks are processed in `userContentController:didReceiveScriptMessage:`, which is step five of the seven. Navigation and external links are routed in the WKNavigation delegate callbacks, which is step six. Both steps follow the point where the webview controller has been pushed or presented with the campaign URL, and both come before teardown, when the message handlers are removed.